A string shaped like `ServerName:tool_name` in an Agent Skill's instructions points to a tool on an MCP server. Its presence means the access involved no longer stops at the Skill's own boundary. For that reason, enterprise admins evaluating a Skill ahead of approval treat the finding as serious: in the risk tier assessment it falls under MCP server references, which is rated High concern.